Advisors read the same kind of table for many households, and identical columns in an identical order are what make it quick to scan. That is why each account or position gets a single row under four unchanging headings, running from Account / Position to Intended per plan, then Actual titling / beneficiary, and finally Match?. Additional values or notes may appear only after that last column. The format defines the comparison table of the estate-and-tax-brief skill in Anthropic's Claude for Financial Advisors plugin.